A university lab manager set up a trace export this morning and wants to know whether anything has been delivered yet. The `anthropic_beta_telemetry_destinations` data source in the public beta Anthropic Terraform provider reports this in `delivery_health.traces`, which holds the most recent results of span deliveries to each destination.

It has three attributes. `last_success_at` is the time of the most recent successful delivery, and it is `null` until a delivery has succeeded. `last_error` is a message describing the most recent failed delivery, and `last_error_at` is the time of that failure. Both are null until a delivery first fails.

```hcl
data "anthropic_beta_telemetry_destinations" "all" {}

output "last_success" {
  value = data.anthropic_beta_telemetry_destinations.all.items[*].delivery_health.traces.last_success_at
}
```

If all three attributes are null, no delivery has succeeded or failed yet.